**Reusing the name of an existing S3 bucket**

Suppose your AWS account already contains a bucket called `acme-archive`, and you plan to let the Claude Console's setup file create the bucket for customer-owned storage under Enterprise Frontier Safeguards (EFS), currently in beta. In that case `acme-archive` is off limits for the registration, since a bucket created by the setup file shouldn't take the name of one you own. Pick a fresh name and send it as `bucket_name` in the `provider_config` of the Admin API request.